Every case scored zero after a developer edited a tool's configuration in a weather-briefing agent for sailors. The server had rejected the setting, but the eval runner caught the error, retried, recorded zeros and worked through the whole set.

Eval hill-climbing (`/claude-api hillclimb`), which changes a Claude-powered app and re-runs a fixed eval, has a gate for this called the premise probe. It applies when the round changes a config-surface lever rather than prompt content: a model parameter, a tool config, `effort`, or anything validated server-side at create or call time.

Run one case first and confirm that the lever is accepted. Where the response exposes the value, also confirm that it is echoed back. A loud validation error on that one case is the cheap outcome. The expensive one is a runner that degrades the config error into retries or scored zeros and runs the full set anyway.